**Q: I'd love to make a little Zoom App that swaps the user's backdrop and flips their self-view. Is there anything in the SDK for cameras and video?**

Yes, under the Media APIs of the Zoom Apps SDK (`@zoom/appssdk`). The API reference in the Zoom plugin for Claude shows four methods for this. `listCameras()` returns `{ cameras }`. `setVirtualBackground(options)` takes `imageData`, supplied as base64 image data, and `removeVirtualBackground()` is called with no arguments. `setVideoMirrorEffect(options)` takes `mirrorMyVideo`, shown set to `true`.

```javascript
const { cameras } = await zoomSdk.listCameras();
await zoomSdk.setVirtualBackground({ imageData: 'base64-data' });
await zoomSdk.removeVirtualBackground();
await zoomSdk.setVideoMirrorEffect({ mirrorMyVideo: true });
```

The string `'base64-data'` is a placeholder for your encoded image.